**Procedure: returning a Claude Code login to the macOS Keychain**

On macOS, Claude Code stores credentials in the login Keychain, which is encrypted. If the Keychain refuses the write, for instance because it is locked in an SSH session or because its password no longer matches your account password, the login is saved to the plaintext file `~/.claude/.credentials.json`. A Console login that creates an API key fails until the Keychain accepts writes again.

**1. Diagnose.** Run `claude doctor` in the shell where you run Claude Code, and look for a warning that begins `macOS Keychain is not writable`.

- With no such warning, go to step 4.
- If the warning's fix says `Unlocking the Keychain won't help`, follow that fix. If the shell is sandboxed, begin these steps again outside the sandbox.
- With any other fix, go to step 2.

**2. Unlock.**

```bash
security unlock-keychain ~/Library/Keychains/login.keychain-db
```

Type the Keychain password when asked, then rerun `claude doctor`. A successful unlock removes the warning from the report.

**3. Resync, if unlocking didn't help.** In Keychain Access, select the `login` keychain and choose **Edit > Change Password for Keychain "login"** to match it to your account password. Run `claude doctor` once more, and continue when the warning is gone.

**4. Log out and in.** Run `/logout`, then `claude`, and log in. The login is now stored in the Keychain.

Warning: logging out deletes credentials such as your login, saved MCP server logins and plugin secrets from the Keychain and from the plaintext file. Re-authorize your MCP servers and enter plugin secrets again afterward.